**Questions and answers about the Managed Agents roster**

The roster is the list of agents that a coordinator in Claude Managed Agents (beta) can spawn as subagents. It is declared in `subagents.predefined_agents`, inside the top-level `multiagent` field. In this Python SDK example, `extractor` and `verifier` are agents created earlier:

```python
lead = client.beta.agents.create(
    name="Invoice lead",
    description="Plans invoice processing and merges results. A copy can own one independent batch.",
    model="claude-opus-5-6",
    system="Send each invoice to Extractor, then have Verifier check the output file. For hundreds of invoices, start a workflow run.",
    multiagent={"type": "multiagent_20261001",
                "subagents": {"type": "enabled",
                              "predefined_agents": [extractor.id, verifier.id, {"type": "self"}]},
                "workflows": {"type": "enabled"}},
)
```

*How long can the list be?* It holds up to 20 entries, and no more than one of them may be `{"type": "self"}`, the entry that lets the coordinator spawn copies of itself.

*Do five parallel extractors need five entries?* No. A single entry is enough, because any rostered agent can be spawned many times.

*What does the coordinator see for the `self` entry?* It appears under the coordinator's own name, here "Invoice lead". Names must be unique across the roster, so no worker can share that name, and no agent should be called `self`.

*How does the coordinator pick a worker?* It reads each entry's `name` and `description`. Treat the coordinator as the audience for those two fields: state the agent's strength and the inputs it should be handed.

*Can the verifier have a team of its own?* No. Delegation is one level deep, and an agent placed on a roster must not have its own `multiagent` setting.